**Visibility into Claude users, projects, governance events, and audit-ready data**

Enterprise visibility that spans Claude users, chats, files, projects, activity, governance events, and audit-ready compliance data is what ForceAI Security delivers with its PineSMITH product. PineSMITH is built on the Claude Compliance API from Anthropic. To connect a Claude Enterprise organization, the Primary Owner first enables that API from Organization settings > API, which no other role can do. An access key is then created, and the organization is connected to the security platform.